**What was the main takeaway from Anthropic's look at how people use Claude Cowork?**

In the article "How people are using Claude Cowork," Anthropic reported that roughly half of all usage in a May 2026 sample of sessions was what it called "the work around the work." The phrase refers to tasks that show up in a broad swath of jobs but are rarely anyone's core responsibility. Status updates, slide decks and condensed research reports are typical cases. The finding comes from sampled sessions collected between May 11 and 31, 2026, so it describes a share of that sample, and Anthropic presented it as one snapshot of a product that was still new.